**Bundle credentials and sign-ins on the runner image**

A bundle credential is a host sign-in saved in a Claude Tag bundle, and it is where sign-ins that sessions need belong when Claude Code self-hosted runners use the self-hosted Agent Proxy (public beta). Sessions run as the runner's user, so keep any sign-in you don't want sent through the proxy, such as a `.netrc` entry, off the runner image. In addition, the runners' cloud identity and Kubernetes service account must not be granted any right that is ruled out for protecting the Agent Proxy VM and its disk.